**If I deny IAM actions for a principal on Claude Platform on AWS, will that block the Cost page in the Claude Console the way it blocks Files?**

No. IAM actions govern only pages that read and write through the AWS gateway, and Cost isn't one of them.

Through the gateway: Files, Skills, Batches, Sessions, Environments, Credential vaults, Memory stores, Webhooks, Encryption keys, Workspaces (except spend limits), and Agents (except the **Observability** tab).

Straight to Anthropic, bypassing IAM action checks: Usage, Cost, Logs, HIPAA compliance, Spend limits, Rate limits (except the **Request higher limits** button), Agents overview (except the list of agents), and Compliance (except the **Compliance API** toggle).

Some pages in the second group still depend on the Console role: Logs, HIPAA compliance, and Compliance need Admin.